**Q: Claude Security plugin: where does `patches.json` live, and what's its top-level shape?**

In the Claude Security plugin for Claude Code, the Security Lead agent writes `patches.json`, the fix job's working record, into a directory called the patch working ground:

```
<report dir>/.claude-security-run/patch-<ts>/patches.json
```

The file is a single object with a `units` array, and the array holds one entry per finding selected for fixing. Trimmed to the fields every unit carries, it looks like this:

```json
{
  "units": [
    { "id": "F1", "title": "SQL injection in report export query", "status": "patch_written" },
    { "id": "F3", "title": "Path traversal in attachment download", "status": "declined" }
  ]
}
```

Real entries need further fields depending on their status. A finding that ends without a patch still has its own unit.